**yolo-datasets (Ultralytics YOLO plugin)**

`yolo-datasets` is the dataset skill in the Ultralytics YOLO plugin listed in the Claude marketplace. The listing says to use it when uploading, annotating, building, converting, analyzing or debugging datasets. It applies both in Ultralytics Platform and with local YOLO. Among the topics its description names are Platform dataset management and Smart and Batch Annotation.